Adding a view-only custom role will not stop someone from attesting on the Security posture page in claude.ai if that person also has a higher tier of access. A member with the **Custom** role type who holds **Can manage** keeps the ability to attest and clear attestations after receiving **Can view**. The cause is the order of precedence: when several tiers fit, the first applies. **Owner**, **Primary owner**, and **Owner access** share the top position, **Can manage** is second, and **Can view** is last.